A backend engineer at a pet food subscription company has a list of tickets for the quarter: book parcels, show customers where their orders are, receive status updates automatically and compare delivery costs. He wonders whether one Claude plugin spans the whole list or only the first ticket.

The Voila API plugin in the Claude plugin marketplace claims that range. According to its listing, the plugin equips Claude with knowledge of three things: Voila's REST API schemas, its shipment workflows and its courier management capabilities. The listing says this knowledge covers shipment creation, real-time tracking, manifesting, collections, webhooks and pricing. His tickets line up with four of those six topics, namely shipment creation, real-time tracking, webhooks and pricing. After installing the plugin, he can take the tickets one at a time, asking Claude, for example, "How do I set up webhooks for tracking updates?"